**Timeline: one user's Slack credential in Claude Managed Agents**

This timeline follows a vault, the Managed Agents object that stores credentials for MCP servers, through four moments in a Go application. Every call sits under `client.Beta.Vaults`.

**Sign-up.** The application calls `client.Beta.Vaults.New`. In `anthropic.BetaVaultNewParams` it sets `DisplayName: "Alice"` as a readable label and `Metadata: map[string]string{"external_user_id": "usr_abc123"}` to tie the vault to the matching record in its own user table.

**Slack connected.** With OAuth tokens in hand, the application calls `client.Beta.Vaults.Credentials.New`. The refresh settings include the OAuth client secret for the token endpoint, which is assigned to `Refresh.TokenEndpointAuth`:

```go
endpointAuth := anthropic.BetaManagedAgentsMCPOAuthRefreshParamsTokenEndpointAuthUnion{
    OfClientSecretPost: &anthropic.BetaManagedAgentsTokenEndpointAuthPostParam{
        ClientSecret: "abc123...",
    },
}
```

**Tokens refreshed.** The application now has a newer access token, expiry and refresh token. It rotates the existing credential with `client.Beta.Vaults.Credentials.Update`, passing this value as `Auth`:

```go
newAuth := anthropic.BetaVaultCredentialUpdateParamsAuthUnion{
    OfMCPOAuth: &anthropic.BetaManagedAgentsMCPOAuthUpdateParams{
        AccessToken: anthropic.String("xoxp-new-..."),
        ExpiresAt:   anthropic.Time(time.Date(2026, time.May, 15, 0, 0, 0, 0, time.UTC)),
        Refresh: anthropic.BetaManagedAgentsMCPOAuthRefreshUpdateParams{
            RefreshToken: anthropic.String("xoxe-1-new-..."),
        },
    },
}
```

The variant is still named `OfMCPOAuth`, but the types around it are the update versions: `BetaManagedAgentsMCPOAuthUpdateParams` and `BetaManagedAgentsMCPOAuthRefreshUpdateParams`.

**Account closed.** The last call archives the vault, using an empty params struct as the third argument:

```go
_, err = client.Beta.Vaults.Archive(ctx, vault.ID, anthropic.BetaVaultArchiveParams{})
```